Firmware engineers at a weather-station maker wrote careful guidance for Claude on summarizing code changes. They find themselves pasting it in by hand, since asking for help with a commit message does not bring it up. Its one-line summary says only "Git support."

The guidance is an Agent Skill, and discovery of a Skill depends on the `description` field in its `SKILL.md` frontmatter. A working description is specific, includes key terms, and joins two things: what the Skill does, and the triggers or contexts for using it. Anthropic's Git Commit Helper example has both parts:

```yaml
description: Generate descriptive commit messages by analyzing git diffs. Use when the user asks for help writing commit messages or reviewing staged changes.
```

The first sentence states the capability. The second lists the occasions, with terms such as "commit messages" and "staged changes" that the engineers' requests actually contain.